**Cowork and auto mode settings don't control Claude Duet**

Cowork and auto mode can each be turned off for an organization, and doing so doesn't affect Claude Duet. Claude Duet for Mac follows the organization's Claude Duet setting instead, which must be on for members on Team and Enterprise plans (the Mac app is in private beta on Enterprise). Its apps and folders features follow the Computer use setting for Claude Desktop, which is off by default.